A single drag of the install link into Blender does not finish the installation. The first drop only makes Blender ask to add the lab extension repository, a request you must allow. Dropping the identical link again performs the actual install. The link comes from the Blender MCP Server page, kept open in a browser next to Blender, and what it installs is the add-on that Claude's Blender connector needs in order to communicate with Claude Desktop.